The `try-it` skill in the Eksplane plugin, listed in the Claude marketplace, runs Eksplane without an AWS account. It puts the whole Eksplane AWS/EKS platform and a sample shop on one Linux machine or a GitHub Codespace, where a person can then practise on it. The skill is meant for people who want to try, demo, evaluate or sandbox Eksplane.